An assistant principal reviewing tiered reading lessons worries that struggling students are being given an easier goal than their classmates, and one teacher supplied no details about individual students. Anthropic's `k12-lesson-differentiation` skill (repository anthropics/k12-teacher-skills) addresses both points in its ELA teacher plan. The Learning Objective is the same for the below, at and above grade-level tiers, and it is preserved from the lesson that the teacher started with. This matches the skill's rule that every tier addresses the original standard. When no specific learner needs were provided, the plan's header records the fallback in these words: "UDL defaults applied — sentence supports and vocabulary support across all tiers." UDL defaults is the skill's name for those two supports. If the teacher did specify learner needs, the header describes them in that spot instead.